Harvey's "secret sauce," according to its Head of Applied AI, Niko Grupen, is an environment where domain experts are embedded into teams and processes. At the legal AI company, legal researchers who are former Big Law attorneys sit alongside AI researchers and engineers. Grupen said in Anthropic's case study that "They whiteboard together from concept, mapping legal problems to model problems."